**MCP extension (definition)**

An MCP extension, as SEP-2133 (created 2025-01-21) defined it, is an optional addition to the Model Context Protocol specification that defines capabilities beyond the core protocol. The functionality it enables may be modular, such as a distinct feature like authentication; specialized, such as industry-specific logic; or experimental, such as a feature being incubated for possible inclusion in the core. SEP-2133 is a Final proposal kept as a historical record, so the current MCP specification takes precedence where they differ.